**Finding who changed a setting, or comparing against kept configuration**

Suppose a setting for Claude in a Slack channel has changed and the question is who did it. The place to look is Claude Tag Activity Feed events. A different need arises when a team maintains its own copy of the intended configuration and wants channels checked against it: that calls for syncing Claude Tag settings from version control. Neither job is the purpose of a settings audit with the Claude Tag API, the beta API for Claude Enterprise organizations.